# A conversation about leaf version 0x02 and an old axt-verify

*Two engineers discuss the Access Transparency transparency log (beta) and `axt-verify`, Anthropic's open-source verifier for it.*

**Ines:** Version `0x02` only adds the optional `user_profile_id`. Our events don't have it. Why would an old release fail them?

**Tomas:** Think about how inclusion is checked. For each new event on the Activity Feed, the verifier rebuilds the candidate leaves, hashes them, fetches the inclusion proof, and follows the audit path from the event's index to the checkpoint's root hash. Any single candidate that reproduces the root is enough.

**Ines:** And the JSON is identical under both versions when the field is absent.

**Tomas:** The JSON is, but the entry starts with a version byte, so the hashes differ. A release before `v0.2.0` rebuilds `0x01` alone. Every release handles `0x01`, while `0x02` takes `v0.2.0` or later.

**Ines:** So once the log writes `0x02`, no candidate matches.

**Tomas:** Right. Each event with a `0x02` leaf is reported as a verification failure, optional field or not, and the exit status is `1`. The `0x01` leaves keep verifying.

**Ines:** Normally, no match means we were served a different event from the one the log committed.

**Tomas:** Which is why I check the release first:

```bash
axt-verify version
```

If it isn't among the releases that rebuild the latest leaf version, I upgrade. If none had been published yet, I'd upgrade as soon as one was. A brand-new installation gets the newest release anyway.

**Ines:** Do we lose our history?

**Tomas:** No. Run the capable release on the same `--state` file. Those failures clear, and the append-only check picks up where the last run stopped.